Bakery staff dictate wholesale requests into a tablet, and Claude turns them into an `Order`, a Pydantic model. The 0.x code asked the parsing call to stream with `client.messages.parse(..., output_format=Order, stream=True)`, which breaks on version 1.x of the `anthropic` Python SDK because the `stream` argument is gone (it never streamed anyway).

The streaming helper is the replacement, and it takes the same structured-output types:

```python
with client.messages.stream(..., output_format=Order) as stream:
    message = stream.get_final_message()
if message.stop_reason != "end_turn":
    raise RuntimeError(f"No structured output: {message.stop_reason}")
order = message.parsed_output
```

`get_final_message()` returns the finished message. The check on `stop_reason` comes before the read of `parsed_output`: any reason other than `"end_turn"` is treated as no structured output, and the code raises with that reason instead of passing a missing order on to the kitchen.